**Q: I added a broker redirect URI for Claude Desktop's local Microsoft 365 connector, and after saving, Entra moved the `msauth` one to an iOS / macOS section. Did I put it in the wrong place?**

That placement is expected. Microsoft Entra may display the `msauth` URI under a separate **iOS / macOS** section after you save.

For brokered sign-in on managed devices, where sign-in goes through the operating system's identity broker, the Entra app for the local Microsoft 365 connector in Claude Desktop on 3P needs the broker redirect URI for each operating system that you deploy to. These come in addition to `http://localhost` for browser sign-in. Under **Authentication**, select **Edit** on the **Mobile and desktop applications** section (older portals have an **Add URI** row), add the URI, and select **Save** at the top.